**viaNexus vAST: An Introduction**

viaNexus vAST is a listing in the Claude marketplace that brings financial data into AI workflows. The data comes from viaNexus, a financial data marketplace that delivers prices, news, fundamentals and global macroeconomic data directly from its provider partners.

In its own description, viaNexus is the leading financial data marketplace and fintech infrastructure for AI workflows. The company presents its offering as one unified integration that spans four areas: agentic finance, global macro, corporate actions and equity research. Corporate actions are company events such as dividends, stock splits and spinoffs.

The name vAST is short for viaNexus Agentic Service Technology. This technology powers the viaNexus MCP server, where MCP is the Model Context Protocol, a standard through which AI applications connect to outside tools and data. viaNexus describes the server as an agent-ready financial data layer, built for large language models (LLMs) and autonomous AI agents. Claude is one of several environments it targets. The others are Cursor, ChatGPT and custom Python/TypeScript environments.

An agent connected to the server works through its tools, and the server provides six of them:

- `current_date`
- `get_rule`
- `create_rule`
- `delete_rule`
- `search`
- `fetch`

Three names are therefore worth keeping apart. viaNexus is the marketplace that obtains data from provider partners, vAST is the technology behind the agent-facing service, and the MCP server is the component that exposes the six tools to an agent.